Finished translations have to be delivered through each client's web portal. At one agency, an agent fills in the job number, and then a coordinator attaches the file by hand.

The browser use tool (`browser_toolset_20260801`) on the Claude API can do that step with `file_upload`, which sets the files on a file-input element. Its `target` is a `RefTarget`, an element reference such as `ref_2`. Files come from `paths` on the filesystem of the executor (the agency's code that drives the browser), from `document_ids` that the application has staged, or from both. Every call needs at least one of the two.

The member is disabled by default and should be left off unless needed. Here it is needed, so the `tools` entry for a supported model such as `claude-sonnet-5-5` enables it:

```json
{
  "type": "browser_toolset_20260801",
  "configs": { "file_upload": { "enabled": true } }
}
```